The **New Look** setting in the Claude Code VS Code extension determines which control uninstalls a plugin in the `/plugins` dialog. With the setting on, select **More actions > Uninstall** on the plugin's row. With it off, click the trash icon on the row. In both cases the plugin is uninstalled from the scope shown on that row.